It is her first semester teaching ninth-grade English, and a new teacher has two tasks due by Monday: a plan for a class on persuasive essays and a grading guide for the essays that follow. She doesn't know where to begin with an AI assistant.

Claude for Teachers, which Anthropic offers free to verified K-12 educators in the US, has a Teachers page that matches both tasks. As shown in Anthropic's changelog, the page has two cards, "Plan a lesson" and "Build a rubric." A rubric is a scoring guide, which is what she needs for grading. Each card carries a "Try in chat" option. She would use "Try in chat" on the "Plan a lesson" card for the class plan and on the "Build a rubric" card for the essay scoring.